`distinct_shared_artifacts_viewed_count` under `chat_cowork_unified_metrics.chat` is typed as a number or null, but its value is always null. Shared-artifact views are not currently measured. The field appears in List User Activity (`GET /v1/organizations/analytics/users`), which serves Claude Enterprise organizations through an API key with the `read:analytics` scope, in the part of the response covering chat activity while Chat and Cowork unified (Cowork's features inside claude.ai chat) was turned on.